# Questions and Answers: ARIA and the "Let Claude Audit" Advice

**What is ARIA?**
ARIA stands for Adaptive Runtime Intelligence. Idriss Benguezzou and Adam Hnaien built it for Anthropic's Built with Opus 4.7 hackathon, where it won the Best Use of Claude Managed Agents prize. It aims to turn an experienced maintenance engineer's instincts into an affordable, fast-to-set-up AI system. Five agents watch live machine signals, and when one detects a failure or predicts that one is imminent, it produces a work order analyzing component, failure mode, urgency, parts and intervention window.

**What part did Claude Managed Agents play in ARIA?**
Claude Managed Agents handled the agent infrastructure, the hosted layer that ARIA's product was built around. The builders made the domain logic and design decisions by hand.

**What advice did the ARIA team give other builders?**
The advice was "Let Claude audit." It concerns the order of work: a review of existing work comes before new work.

**How does that audit loop work in practice?**
Benguezzou's recommendation has two steps that repeat through a project:

1. Ask Claude to find if there is anything wrong with what has already been built.
2. Build the next thing only after that check.

His verdict on the practice was brief: "That loop is underrated."

**Did ARIA draw interest beyond the hackathon?**
According to Anthropic's June 15, 2026 article on the winners, it did. Once the hackathon's results were announced, companies working on exactly this factory-maintenance problem reached out about the project.